To restore an earlier version of an AI agent quickly after a compromise, a team needs the restoration steps written down, the previous versions kept available, and the procedure tested periodically. Testing matters because, as Anthropic cautions, procedures that were never tested fail at the moment they are most needed. Anthropic's guide "Zero Trust for AI agents" calls this set of practices documented rollback procedures and places it at Foundation, its entry tier, as the starting point for recovery.